**Near misses survive the screening**

A Claude API setup that lands slightly under the quality bar in a screening run stays in contention, provided the shortfall is within the margin written down beforehand. So does one that is slower than a rival but scores better or costs less, or whose extra seconds are within the noise. Cost has its own cutoff: exceeding the limit per task by more than the noise means no full eval pass. A measured latency search applies this policy after its quick first pass and calls it dropping only clear losers.